`quickstart.rb` is the script that makes a first Claude API call with the Anthropic Ruby SDK. Its opening line, `require "anthropic"`, loads the SDK. The file belongs in a Bundler project directory named `claude-quickstart`, which is prepared with `bundle init` followed by `bundle add anthropic`. Bundler also launches the script, so the run command starts with `bundle exec`.

```bash
mkdir claude-quickstart && cd claude-quickstart
bundle init
bundle add anthropic
# write quickstart.rb, starting with: require "anthropic"
bundle exec ruby quickstart.rb
```